**Q: On-Call Kit setup: what's the very first step, and what does it produce?**

A: Phase 0, called Discover. In this phase of Anthropic's On-Call Kit (anthropics/oncall-kit), Claude enumerates the connections that the Slack incident channel has and probes read access on each one. The output is a generated file, `STACK.md`. It maps each abstract capability that the kit's skills (its markdown instruction files) refer to, such as the metrics source or the pager, to the tool that the channel actually has connected, for example "metrics" to Grafana. The gate for Discover is a human confirming that capability map. Setup moves on to Phase 1 (Mine) only after that approval.